A Rust project has one extra preparation step before it can script customer-owned storage on Google Cloud Storage through the Claude Platform Admin API, under Enterprise Frontier Safeguards (beta). The SDK's Admin API methods have to be turned on first. You do that when adding `anthropic` to the project with Cargo, by asking for the feature named `admin`:

```bash
cargo add anthropic --features admin
```